**Test setup** sends requests whose external ID or source identity is missing or wrong, and Anthropic's daily check does the same. The IAM roles for your Amazon S3 customer-owned storage bucket (Enterprise Frontier Safeguards, beta) must refuse such requests, which makes those refusals expected. A refusal is unexpected when the request had your external ID together with a source identity that the role accepts. That case might mean an AWS organization policy blocks Anthropic.